**Memory store endpoints: one beta value per platform**

Memory store endpoints are a beta API, and the beta header they take is determined by the platform that serves them.

| Platform | Beta header for memory stores |
| --- | --- |
| Claude API (`/v1/memory_stores` and sub-resources) | `agent-memory-2026-07-22` |
| Claude Managed Agents for Amazon Bedrock | `managed-agents-2026-04-01` |

On the Claude API the two values are not additive: a memory store request that sends both gets a `400` error.